**Data handling in Claude Managed Agents**

Two data handling statuses apply to Claude Managed Agents, and both extend to agents built in the Claude Console.

The first concerns zero data retention, abbreviated ZDR. Managed Agents is not eligible for it. One exception exists: self-hosted Managed Agents under Legacy ZDR. Both parts of that description belong to the exception, which names self-hosting and Legacy ZDR together. The status sits alongside a property of sessions. A session is a stateful resource, and its transcript remains stored until the developer deletes it.

The second concerns HIPAA. Managed Agents is not eligible for HIPAA, and this holds for all Managed Agents sub-features. The self-hosted exception is part of the ZDR status only, and it does not alter the HIPAA status.

| Status | Eligible? | Exception |
| --- | --- | --- |
| Zero data retention | No | Self-hosted Managed Agents under Legacy ZDR |
| HIPAA | No, for every sub-feature | None |

These rules are tied to three endpoints:

* `/v1/agents`
* `/v1/sessions`
* `/v1/environments`

Agents, sessions and environments therefore fall under the same two statuses.

The feature that these rules govern is still a beta. Managed Agents has beta status on two platforms, the Claude API and Claude Platform on AWS, and its required beta header is `managed-agents-2026-04-01`. Beta headers give access to experimental features and new model capabilities before those become part of the standard API.